An executive assistant prepares a briefing by downloading a deck from Google Drive, copying email threads out of Gmail, and pasting all of it into Claude. The gathering takes longer than the writing.

Connectors remove that step. A connector links an app such as Google Drive, Gmail, Microsoft 365, or Slack to Claude, and the assistant sets them up in Customize > Connectors. Connected apps work while Claude carries out a task, so Claude can pull what it needs as it goes.

With Drive connected, the request becomes one sentence: "Find last quarter's board deck in my Drive and summarize what changed since." In the new Claude experience, which merges chat and Claude Cowork, this happens in any conversation. That experience is rolling out on Pro, Max, and Ultra, and is available on Team and Enterprise where Chat and Cowork unified is on.